`input_transformations` is recorded for every response during Arm 2 of the three-arm protocol, the run in which an unfixed Claude API harness is evaluated with `drop_block` set in the eval runner. Its entries point to the `thinking` blocks that were dropped on models with preserved thinking, such as Claude Fable 5.2. The records are then joined to each conversation's eval score and token usage. That join reveals whether conversations that lost reasoning scored worse or consumed more tokens, and how large the difference was.